Picking up an unfinished prior authorization review depends on one saved file, `waypoints/assessment.json`. When that file is found at startup with a status other than "assessment_complete", the user is asked whether to resume. A Y loads the saved assessment and moves on to Subskill 2, the decision and notification stage, while an N archives the assessment and opens a new request. With no such file on disk, work starts from Subskill 1, the intake and assessment stage. This auto-detect resume check is an instruction to Claude in the prior-auth-review-skill of Anthropic's anthropics/healthcare repository.